**How to start a new Zoom App**

These steps follow the zoom-apps-sdk skill in the partner-built Zoom plugin for Claude, kept in the anthropics/knowledge-work-plugins repository. A Zoom App is a web app that runs inside the Zoom client.

1. **Study a sample.** The skill's learning path begins with `zoomapps-sample-js`, which it calls the simplest and most up-to-date. The comprehensive `zoomapps-advancedsample-react` follows, covering In-Client OAuth, Guest Mode and Collaborate. After that, a specialized sample is chosen by feature: Layers, Serverless or Camera Mode.

2. **Choose the SDK version.** The recommendation for new projects is `@zoom/appssdk` version `^0.16.26`.

3. **Load the SDK without a name clash.** The CDN script already defines `window.zoomSdk`. Declaring `let zoomSdk` in app code therefore causes `SyntaxError: redeclaration of non-configurable global property`. Either of these forms avoids it:

```javascript
// CDN script: use a different variable name
let sdk = window.zoomSdk;

// NPM import: module-scoped, no conflict
import zoomSdk from '@zoom/appssdk';
```

4. **Fill in the domain allowlist.** The app's URL must be in the Zoom Marketplace domain allowlist. If it is missing, Zoom shows a blank panel and reports no error. Add `appssdk.zoom.us` too, along with any CDN domains the app uses.

5. **Initialize, then authorize.** `config()` initializes the SDK and requests capabilities, the APIs that the app will use. It must be called before any other SDK method. `authorize()` triggers In-Client OAuth, which authorizes the user with no browser redirect.

```javascript
const configResponse = await zoomSdk.config({
  capabilities: ['getUserContext', 'authorize', 'onAuthorized'],
  version: '0.16'
});
```